**Q: I'm fairly new to all this, and I'd built up a lot of chats in Dispatch before it was retired from Claude Cowork. They'll carry over to my account automatically, won't they?**

They won't. Anthropic's December 11, 2026 changelog entry states that your Dispatch memory and chats don't move on their own, so keeping them takes action from you. Where your organization allows it, there are two routes. On any plan, you can download your Dispatch memory, chats, and task list. On Pro, Max, and Ultra plans, you can alternatively copy them to a private project. These options are in the Claude Desktop app and are available for a limited time.